A catering company owner looks over the latest draft of his menu-quoting skill and sees capital letters creeping in: ALWAYS do this, NEVER do that. He assumes louder rules make a more obedient skill and asks whether to add more.

According to the skill-creator skill in Anthropic's claude-plugins-official GitHub repository, this pattern is a warning sign. Writing ALWAYS or NEVER in all caps, or using very rigid structures, is called a "yellow flag" in skill writing. Where possible, Claude is advised to reframe the instruction and explain the reasoning, so that the model understands why the request is important.

Skill-creator describes this as "a more humane, powerful, and effective approach." The advice is qualified with "if possible," so it is a prompt to reconsider rather than an outright ban. For the caterer, each shouted rule becomes a candidate for a sentence that gives its reason.